Before letting a new tool into his workflow, Kenji likes to open it and read what is inside. He is looking at the `mcp-server-dev` plugin, a set of agent skills for building Model Context Protocol (MCP) servers, and he also wants to know whether it will work for colleagues who use a different coding agent than he does.

Every skill in the plugin has the same layout: a `SKILL.md` file and a `references/` folder. The folder holds supporting material such as auth flows, tool-design patterns, widget templates and manifest schemas, and the agent reads those files on demand. The files follow the open Agent Skills format, so they work with any agent that implements that standard. Kenji's colleagues can use the same skills provided that their agent supports Agent Skills.